**Decision Tree: "I Want Something Gone From This Conversation"**

Follow these questions for any Claude API conversation on a preserved-thinking model (Claude Fable 5.2, Claude Mythos 5.2, Claude Fable 5.1, Claude Mythos 5.1, Opus 5.5+, Sonnet 5.5+, Claude Haiku 5.5). On these models, editing an earlier turn invalidates every `thinking` block after it, producing a 400 error by default or lost reasoning under `drop_block`.

**1. Is the content a secret, personal data or injected text?**
Remove it. This exception holds even though deleting earlier content is otherwise discouraged.

**2. Is the user going back to an earlier point?**
Rewinding, restoring a checkpoint, branching, regenerating, retrying, or editing and resubmitting the latest turn all leave the compared prefix as it was. Nothing needs fixing.

**3. Is this a recovery that strips content and retries with no record of it?**
An unrecorded strip-and-retry has no workaround and must stop. A missing predecessor falls in the same class, Tier 4.

**4. Is the only motive a smaller bill?**
Snipping, pruning old tool results and removing content after a cache breakpoint are prefix surgery, also Tier 4. Stop doing them.

**5. Is the history too long?**
- If the API's threshold compaction or context editing handles it, the prefix stays intact (Tier 0).
- If the client does tail-kept compaction, background compaction or rolling truncation, expect a recurring break (Tier 3) and measure the drops.
- Without the `compact-2026-09-04` beta, prefer simple compaction run synchronously. Tail-kept or background compaction has no append-only client-side form in that case, so either send `drop_block` starting at the swap or strip thinking from the retained turns.